The vault credentials endpoint of the Claude API accepts a `wag` credential, which enables workload authorization grants in Claude Managed Agents (beta, by request). This cURL call uses a CLI sign-in token, though any supported credential works in the `Authorization` header. Substitute your own vault ID, MCP server URL and scopes.

```bash
curl --fail-with-body -sS \
  https://api.anthropic.com/v1/vaults/vlt_011CZkZDLs7fYzm1hXNPeRjv/credentials \
  -H "Authorization: Bearer $(ant auth print-credentials --access-token)" \
  -H "anthropic-version: 2026-10-21" \
  -H "anthropic-beta: managed-agents-2026-04-01" \
  -H "content-type: application/json" \
  -d '{
    "display_name": "Tickets",
    "auth": {
      "type": "wag",
      "mcp_server_url": "https://mcp.example.com/mcp",
      "scope": "tickets:read"
    }
  }'
```